Producing a Word file with Claude through the Messages API can rely on a Skill that Anthropic has already built. Add an entry to `container.skills` whose `skill_id` is the short name `docx`; the other short names are `pptx`, `xlsx`, and `pdf`. A version may be left out, given as `latest`, or written as a date like `20251013`. What marks the entry as a pre-built Anthropic Skill is the `type` value `anthropic`. In Python, with the code execution tool that Agent Skills require:

```python
container={"skills": [{"type": "anthropic", "skill_id": "docx"}]},
tools=[{"type": "code_execution_20250825", "name": "code_execution"}],
```